**I'm new to administering Claude Enterprise and was asked what records we can pull out for review. Is there an API for that, and is it only chats?**

The Compliance API does this, and it covers more than chats. It retrieves six kinds of data for audit and export: activity, chats, files, projects, session transcripts, and users. It serves security, legal, and compliance teams at Claude Enterprise organizations, and you use it by calling Anthropic's API.

It works after the fact, so it tells you what already occurred. Stopping a prompt before the model sees it is the job of a separate Claude Enterprise feature, Inference hooks, in which a server your organization operates returns an allow or deny verdict for each governed request.